**A stale profile name stops PHP client construction**

An environment that still points at a deleted or broken profile could keep working with older Anthropic PHP SDK versions, because they skipped a named profile that was missing or invalid. With the release for Claude API version `2026-10-21`, building a client with no credential argument fails if the lookup reaches that profile. Check the value of `ANTHROPIC_PROFILE` when upgrading. The failing call is this one:

```php
$client = new Client();
```

The exception class is `Anthropic\Core\Exceptions\AnthropicException`.